**My team is new to using AI alongside our analytics work, and someone suggested adding the dbt plugin to Claude. What is it supposed to do for us, in its own terms?**

The dbt plugin's listing in the Claude marketplace states its aim as making dbt "a native part of your AI workflow." It names three things this is meant to help with: understanding your project, shipping changes, and answering questions from your data. The listing claims the plugin helps you do these "faster, with full context and less friction." That wording is the listing's own description of the plugin's purpose. The concrete abilities it cites are browsing models, sources and lineage, querying metrics from the semantic layer, and triggering jobs on the dbt platform.